**Glossary: beta terms for operating Claude agents**

The five platforms meant below are the Claude API, Claude Platform on AWS, Amazon Bedrock, Google Cloud Vertex AI and Microsoft Foundry.

**API spans.** One of two kinds of OpenTelemetry tracing for Claude, covering the Messages API and Managed Agents. They are in beta on the Claude API and Claude Platform on AWS only. Bedrock, Vertex AI and Foundry users have SDK spans alone.

**Compaction and context editing.** Two features in beta on all five platforms. For Claude Fable 5.2 and Claude Mythos 5.2 on Bedrock, on-demand, background and keep-tail compaction are not listed, so a design should not rely on them.

**Destination.** The place API spans are sent. It is added through the Admin API or the Console. On Claude Platform on AWS, the routes are Amazon's gateway with SigV4 and IAM, or the Console.

**Managed Agents.** A beta orchestration feature on the Claude API, Claude Platform on AWS and Bedrock. The Bedrock version uses a different SDK client and offers fewer features. Vertex AI and Foundry do not have it.

**SDK spans.** OpenTelemetry spans that the SDKs emit inside the application. They are in beta on all five platforms.

**Self-hosted sandbox.** A beta feature with narrower reach than Managed Agents: the Claude API and Claude Platform on AWS have it, and Bedrock does not. On Claude Platform on AWS, sessions on self-hosted environments cannot attach memory stores.

**Worker.** The part of a self-hosted sandbox setup that must authenticate. On Claude Platform on AWS, Console environment keys do not work, so it uses IAM/SigV4 or an AWS-Console API key plus `AnthropicSelfHostedEnvironmentAccess`. The list endpoint `GET /v1/environments/{id}/work` is unsupported there, and the remaining work endpoints are fine.